# Four Connectors Behind Prior Authorization Review

The Prior Authorization Review Skill is a Claude Code skill in Anthropic's anthropics/healthcare GitHub repository. It helps health insurance payer professionals process prior authorization requests, and its output is a draft recommendation that appropriate professionals must review and confirm. Among its files is `references/tools.md`, titled "Healthcare MCP Tool Reference", a quick guide to the tools of four MCP connectors: Clinical Trials, CMS Coverage, ICD-10 and NPI. One tool from each shows what kind of question that connector answers.

The Clinical Trials connector reaches ClinicalTrials.gov through `trials_search`. A query can be built on condition, intervention, sponsor, location, status or phase, and a geographic radius search is supported. Up to 100 results come back, with the most recently updated trials first.

The CMS Coverage connector deals with Medicare coverage documents. Its `cms_search_all` tool runs one unified search across National Coverage Determinations (NCDs), Local Coverage Determinations (LCDs) and Articles, and it is a good place to begin when the document type is unknown.

Diagnosis coding belongs to the ICD-10 connector, whose primary entry point is `icd10_search_codes`. It accepts a clinical description, a symptom, a condition or a partial code. For one specific code, `icd10_get_details` supplies the description, billability, chapter placement and coding guidance.

Provider information comes from the NPI connector. Given a provider's 10-digit NPI number, `npi_lookup_provider` returns that provider's demographics, addresses, specialties and identifiers.